Manual image inspection is part of Step 3 in FORMS.md, the form-filling guide of the PDF skill in the research-agent demo (anthropics/claude-agent-sdk-demos), and applies to forms without fillable fields. It tells Claude: "CRITICAL: Do not proceed without visually inspecting validation images". Those images mark entry areas in red and labels in blue. Red rectangles must cover only input areas and must not contain any text, while blue rectangles should contain label text. For a checkbox, the red rectangle must be centered on the checkbox square and the blue one should cover the checkbox's text label.